**Opus 5.6, bedrock-runtime, screen control: supported?**

*Need a yes or no, plus the fallback options.*

Yes. On Amazon Bedrock (bedrock-runtime), the computer use tool, Claude's screenshot, mouse, and keyboard control, is available for Claude Opus 5.6. The other available models there are Claude Fable 5.2, Mythos 5.2, Fable 5.1, Mythos 5.1, Fable 5, Opus 5.5, Opus 5, Opus 4.8, Sonnet 5.6, Sonnet 5.5, Sonnet 5, and Haiku 5.5. Claude Mythos 5 isn't on that list.

Five older models have the tool in beta on bedrock-runtime: Claude Opus 4.7, Opus 4.6, Opus 4.5, Sonnet 4.6, and Haiku 4.5. These lists apply to bedrock-runtime only. The separate Amazon Bedrock list doesn't include Opus 5.6.